**Q: When someone reports a Zoom Meeting SDK bug, I figure knowing the platform is enough to get started. Is that all the Zoom plugin's triage asks for up front?**

No, the platform is only part of it. The first step of the Meeting SDK triage intake in the partner-built Zoom plugin for Claude asks for the platform, chosen from `web`, `android`, `ios`, `react-native`, `electron`, `windows`, `macos` or `linux`. That same step also asks for the exact SDK package and version, and for the Zoom client version when it is relevant. A report that says only "Android" leaves the first step incomplete until the developer names the package and version they have installed.